# Three YAML files that share one audience

On a self-hosted Claude Managed Agents server, an agent token is a short-lived signed JWT naming an agent, and its audience names the receiver. The same audience shows up in three places.

**1. The server's settings file**

```yaml
agent_identity:
  issuer: https://agents.example.com
  key_file: /run/cma-server/agent-identity/signing-key.pem
  direct:
    audiences:
      - audience: https://mcp-gateway.example.com
        urls:
          - https://mcp-gateway.example.com
```

The `urls` prefixes confine where the server sends tokens for that audience. List only MCP servers run by operators you trust, because a token lets its holder act as the agent there until it expires.

**2. The agent's MCP server entry**

```yaml
mcp_servers:
  - type: url
    name: tickets
    url: https://mcp-gateway.example.com/tickets
    auth:
      type: agent_token
      audience: https://mcp-gateway.example.com
```

This `auth` block makes the token the agent's credential. It is sent as `Authorization: Bearer <token>`, and no vault credential goes with it.

**3. `check-gateway.yaml`**

The gateway test reads a reduced copy of the first file. Keep just the `mcp` and `agent_identity` sections, plus `limits.mcp_call_timeout` when the server sets it. Then point `key_file` at the key's location on the machine running the test, for example `./agent-identity/signing-key.pem`, or `./compose/agent-identity/signing-key.pem` if the directory was moved into `compose`.

```bash
./cma-server check-gateway -config check-gateway.yaml -agent agent_011CYm1BLqPXpQRk5khsSXrs \
  -url https://mcp-gateway.example.com/tickets
```

The command tries valid and invalid tokens against the gateway. The `-agent` value must be an agent that the gateway allows, and a root-owned key calls for `sudo`.